`/.well-known/oauth-protected-resource` is the well-known URI at which a Model Context Protocol (MCP) server can serve its Protected Resource Metadata, the RFC 9728 document listing its authorization servers. The 2026-07-28 MCP specification allows two placements: at the path of the server's MCP endpoint, or at the root. For an endpoint at `https://example.com/public/mcp`, the endpoint-path form and the root form are, respectively:

```
https://example.com/.well-known/oauth-protected-resource/public/mcp
https://example.com/.well-known/oauth-protected-resource
```